# Troubleshooting changes to Claude Tag Bundle credentials

These entries apply to the Claude Tag API (beta, for Claude Enterprise organizations), which adds, updates and deletes the credentials that a Claude Tag Bundle holds for outside services.

**A credential ID that used to work returns `404`.** A person may have replaced the secret in claude.ai. That action gives the credential a different ID and retires the old one. Updates made through the API don't do this, since they keep the ID. List the Bundle's credentials to locate the current ID, as in this Python example:

```python
import anthropic

client = anthropic.Anthropic()

for credential in client.beta.organization.claude_tag.bundles.credentials.list(
    "capp_011CZkZjLP1cWxj5EtMmdgbq"
):
    print(credential.id, credential.display_name)
```

**One credential can't be deleted while others can.** Check whether its `read_only` field is `true`. The API can't delete such a credential, so remove it in claude.ai. Credentials that aren't read-only are deleted through the API by ID.

**Nothing in a particular Bundle can be changed.** Some Bundles are editable only in claude.ai. The Bundle attached by an on-call setup is one of them.

**The organization can't add or update credentials at all.** Changes are restricted for some organizations, among them those that store data outside the US.

**Adding a host doesn't work with a hosts-only request.** This update belongs to the group that must include the secret. Send the secret together with the hosts. Also list every host you want to keep, because a list in the request replaces the stored one, while fields you omit stay as they are.